"Vague descriptions produce vague UIs" is the warning given to people writing a build plan for Anthropic's archived long-horizon coding agent demo, whose template says that the agent builds exactly what the plan describes. To avoid that outcome, each page needs its layout, its components, its interactions such as clicks, drags and keyboard shortcuts, and its states when empty, loading or in error. The warning closes the `pages_and_interfaces` element of `BUILD_PLAN_TEMPLATE.md` in riv2025-long-horizon-coding-agent-demo.